**Approval request, with reviewer replies: a dependency-audit agent (Claude Managed Agents beta)**

*The agent runs in a cloud environment, inspects third-party packages, and records findings.*

**Request 1: mount each package's public GitHub repository.**
Declined as written. The agent has `read`, so skills under a mounted repository's `.claude/skills` directory would load as its instructions without review. Mount only repositories we trust.

**Request 2: unpack the packages in the sandbox to avoid that.**
Allowed, but the packages still count as untrusted input, meaning text that outsiders can write. In a cloud environment, reading a file can load `CLAUDE.md` and `AGENTS.md` from its directory and from the parents up to the working directory. Files those reference with `@` and a path load as well, five references deep at most, and the path may lead anywhere in the sandbox, such as `@/etc/hosts`.

**Request 3: a setting that suppresses those instruction files.**
The only one is disabling `read`. This agent needs `read`, so we reduce its other powers.

**Request 4: an MCP tool that closes tracker issues, plus open web search.**
The agent reads repository files, so enable only the MCP tools it needs. A line in a package should not be enough to close an issue, so set that tool to `always_ask`. We would require the same for any change we cannot undo. An agent that changes records should also have its web tools turned off or restricted to sites we operate or trust.

**Request 5: attach the shared memory store of past findings.**
Approved as `read_only`. State it explicitly, because the default is `read_write` and later sessions treat saved text as trusted memory. Come back if the agent must write.